Auto mode in Claude Code changed in version 2.1.261: a link that packs content into a public diagram renderer's URL is now treated as an upload to that site. Such a link is no longer auto-approved unless the user asked for it. That release also extended the dangerous-`rm` safety prompt, which now additionally catches `rm -rf` on positional parameters and inside double-quoted `sh -c` scripts.